Whether a key counts as another organization's in a Claude Managed Agents (beta) sandbox comes down to comparing two IDs. One identifies the key's owner, and the other identifies the organization that runs the session. A difference marks the key as another organization's, unless you have added its owner to your trusted organizations and the key isn't a Claude Code routine token. A routine token keeps its outside status despite the trust. The session-side value is the **Organization ID** in the Claude Console's Organization settings, at platform.claude.com/settings/organization.